Someone who has configured a terminal's cursor shape, blinking, and focus behavior may want Claude Code to respect those choices at the input caret instead of drawing a block. Setting `CLAUDE_CODE_NATIVE_CURSOR` to `1` does this. The variable isn't a two-way switch: `0` means nothing more than leaving it unset, so a session already using the terminal's cursor keeps it, and the drawn block doesn't come back.

```json
{
  "env": {
    "CLAUDE_CODE_NATIVE_CURSOR": "1"
  }
}
```